A food-bank network's developer has rerun the same weekend export three times. Coordinators sent chat messages to Claude on Saturday, yet the export shows no events for anyone opening a chat, so his validation step keeps rejecting the batch.

That validation rests on a false assumption about the Activity Feed of the Claude Compliance API. The `claude_*_viewed` activity types, such as `claude_chat_viewed`, follow each app's loading pattern. A period with chat messages and no `claude_chat_viewed` activities does not on its own indicate missing data, and activity volume in general is not a completeness check.

He should drop the rule and judge the batch in two other ways. The first is the traversal: whether pagination ran until `has_more` was `false`. The second applies to window polling, the pattern of periodic reads bounded by `created_at.gte` and `created_at.lt`, where an overlap or reconciliation pass covers completeness.